How many more eval runs will it take? The owner of a bicycle repair chain asks this about the shop's Claude-powered troubleshooting chat. The remaining misses are scattered across hub gears, tubeless sealant, cargo bike brakes and nine other topics, each worth a case or two and none covered in the prompt. The developer estimates ten further rounds at one fix each.

In the hill-climbing workflow for Claude apps (`/claude-api hillclimb`), the normal loop is serial: one change, one run, then repeat. Against a long tail of small, uncovered dimensions, a single breadth pass covers more ground in one round than that serial loop will in ten. The breadth pass drafts minimal coverage for every uncovered topic in parallel and applies it all at once.

That comparison applies to the long-tail case, where failure categorization shows many dimensions with two or fewer failures each and no existing coverage.